**Do I have to stack IAM roles for Claude Models on Google Cloud (Anthropic managed)? I've been planning to give developers both a read role and a write role.**

One role per person is enough, because the roles are cumulative. Claude Models on Google Cloud (Anthropic managed) has three predefined Google Cloud IAM roles, and each includes everything the one before it allows:

1. `roles/claude.viewer`, displayed as Claude Viewer
2. `roles/claude.user`, displayed as Claude User
3. `roles/claude.admin`, displayed as Claude Admin

A developer with `roles/claude.user` already has all the viewer permissions, and someone with `roles/claude.admin` already has all the user permissions. Choose the level that the person needs and grant that role on the Google Cloud project.